Between steps, a video-editing agent waits about 20 minutes for a render to finish. Its requests have a marker on the fixed instructions plus request-wide caching for the conversation. The developer extended the lifetime on the request-wide setting alone.

On the Claude API, that breaks an ordering rule: cache entries with a longer TTL (lifetime) must come before shorter ones. The explicit `cache_control` marker and the top-level `cache_control` field for automatic caching each default to 5 minutes. Changing only the top-level field puts a 1-hour automatic entry after a 5-minute marker. An agent loop that needs the 1-hour TTL sets it in both places:

```json
"cache_control": {"type": "ephemeral", "ttl": "1h"},
"system": [
  {"type": "text", "text": "<editing instructions>", "cache_control": {"type": "ephemeral", "ttl": "1h"}}
]
```

The opposite mix is allowed: a 1-hour marker on the system prefix followed by a 5-minute automatic tail keeps the longer TTL first.